A patent attorney, Elena, has several documents waiting for her comments, and an inventor has left a question on one paragraph. She wants to see what is pending, read the discussion, and answer at the exact spot.

Collaboration on patent reviews is one of the things the Lightbringer plugin brings into Claude. Lightbringer is a patent and invention management plugin in the Claude marketplace. Once her Lightbringer organisation is connected, Elena can list reviews, read the document along with its comment threads, and respond. She can also add comments, or reply to existing ones, anchored to specific passages, which keeps her answer attached to the paragraph the inventor asked about. The plugin's tools named for this work are `list_reviews`, `get_review`, `respond_to_review`, `add_comment`, and `reply_to_comment`.